**Q: Requests that use a secret reference get refused by our self-hosted Agent Proxy for Claude Code. Is there a checklist, and do I have to restart after every change?**

A secret reference points to an id in the proxy's secrets file. When such a request is refused, check these in order:

1. `SELF_HOSTED_AGENT_PROXY_SECRETS_FILE` is set.
2. The id is in the secrets file.
3. Its value is there and isn't empty.
4. The host is in the entry's `allowed_hosts`.

Restart the proxy after you change the secrets file or a setting. There is one exception: a new `file:` value takes effect without a restart.